**Q: Our Owner changed the channel's environment an hour ago. I went back to my thread, and Claude still can't find the tool we installed. Did the change fail?**

It may have worked fine, because your existing thread can't show it. In Claude Tag (Claude in Slack), threads already underway keep the environment they started on. An environment is the shared cloud configuration that supplies a setup script, environment variables, and a network access level, and a thread from before the change stays on the old one.

Start a fresh thread in the channel and ask Claude to use what was added, for example by running the tool the setup script installed. That new thread is the valid test of whether the change took effect.